**Q: As I understand it, a RED flag from `/review-contract` means the clause has to go to someone with more authority, not just be negotiated by whoever is reviewing. Correct?**

Yes. In the Legal plugin of Anthropic's knowledge-work-plugins repository, the `/review-contract` skill labels RED as "Escalate." A clause earns that label in any of three situations: it falls outside the acceptable range in the organization's playbook (its configured contract positions), it triggers a defined escalation criterion, or it poses material risk. A RED clause requires senior counsel review, involvement of outside counsel, or sign-off from a business decision-maker. This is the difference from YELLOW (Negotiate), which covers off-standard terms that need negotiation but no escalation.